**Claude apps gateway policy matching and session retention**

A Claude apps gateway, by default, applies only the first policy that matches a user and takes any setting that policy leaves out from the catch-all policy (`match: {}`). A policy created to keep users' idle sessions in Claude Desktop on third-party (3P) therefore also needs a copy of any other settings those users need. To keep every user's sessions, set `chatSessionRetentionDays`, `coworkSessionRetentionDays` (the earlier name of `taskSessionRetentionDays`), and `codeSessionRetentionDays` to `3650` in the catch-all policy and keep it last. Set them to `3650` in every other policy that sets any of the three as well.